Before Claude presses anything in a theater's lighting-cue editor, the stage manager wants the chance to say yes or no. The developer has sketched a cycle by hand: send a request, pause for a person, perform the click, return a screenshot, repeat.

The computer toolset in the SDKs covers much of that sketch. For `computer_toolset_20260801`, the computer use toolset that gives Claude screenshot, mouse and keyboard tools, the Python and TypeScript SDKs have a computer toolset class, which is in beta. The developer supplies a driver, either by starting from a partner's driver or by writing one in Python or TypeScript.

The SDK then runs the loop. It also runs the approval callback that the developer passes, which is where the stage manager's decision fits. Handling the tool calls directly through the Messages API remains an option for developers who prefer their own loop.